**Freeing context without losing information**

When an agent can call a tool again and retrieve the same output, the old copy sitting in its context window is replaceable. Dropping it frees tokens, and anything needed later can simply be fetched once more. Tool-result clearing, a context-management feature with first-party Claude API support, works on this principle, and it is lossless provided the tool remains re-callable. For results that are hard to re-fetch, such as those from ephemeral APIs or uploads, compaction is the feature worth trying first.